**We finally agreed on the announcement wording in a long Slack thread. How do I get Claude Tag to turn that into something I can send?**

Ask for the draft inside that thread, and name three things: the format, the length and the source the draft should match.

```text
@Claude turn this thread into an announcement draft I can send to the customer list. Keep it under 200 words and match the messaging doc linked above.
```

In this prompt the format is an announcement draft for the customer list, the length is under 200 words, and the source is the linked messaging doc. The draft lands in the thread. The same prompt shape produces a decision doc or a status memo when you change the format you name.